**Could I use the Compliance API settings endpoint as a quick check that an organization exists?**

It's deliberately unsuitable for that. `GET /v1/compliance/organizations/{organization_id}/settings` gives an identical 404 `not_found_error` body in three situations: your key doesn't cover the organization, the ID isn't a valid UUID, or the endpoint isn't enabled for your parent organization.

```text
organization `91012d09-e48b-438e-a489-1bebfd8fa6f9` not found in this organization's hierarchy
```

The uniform reply ensures that a 404 does not reveal whether an organization exists. Verify IDs against List organizations instead. When an ID you know is good still returns this 404, the settings endpoint is not enabled for your parent organization, and your Anthropic representative is the person to contact.